**Q: Zoom WebSockets vs. webhooks: which is faster, and why?**

WebSockets, according to the comparison in the `setup-zoom-websockets` skill of the Zoom plugin for Claude. A Zoom WebSocket is a persistent, bidirectional connection that stays open, so it is stateful. The skill gives it lower latency because there is no HTTP overhead.

A Zoom webhook works differently: each event arrives as a one-time HTTP POST. Webhooks are stateless, and each event is independent of the others. The skill rates their latency as higher because every event needs a new connection. The difference comes down to one maintained connection against a fresh connection per event.